**How does design-space-explore test a parameter? Will it wreck my model?**

The parametric check in the design-space-explore skill, from Anthropic's Claude for Manufacturing plugin, tests each parameter the engineer names in two steps before recording a result. First, Claude is told to read the parameter's current value and confirm that it exists as an actual model parameter, rather than a dimension typed into a sketch that happens to look similar. Second, Claude tests whether changing the parameter regenerates the geometry that depends on it. Where the CAD tool supports it, that second test can be a small probe change followed by a revert instead of a destructive test. The gentler option depends on what the CAD tool allows.